**We call the Claude API over raw HTTP from one service and through the Python SDK from another. How does each of them opt in to the advisor feature?**

Both send the same beta identifier, `advisor-tool-2026-03-01`. The advisor tool is a beta, server-side tool that lets the model handling the request (the executor) consult a second model (the advisor). Your HTTP service adds a header:

```
anthropic-beta: advisor-tool-2026-03-01
```

The Python service goes through the beta namespace of the client and lists the identifier in `betas`:

```python
response = client.beta.messages.create(
    ...,  # model, messages, and tools including the advisor definition
    betas=["advisor-tool-2026-03-01"],
)
```

The `betas` argument and the header are alternatives, so use whichever one suits each service.